The error `Unrecognized field: sshHostCommands` came from Claude Code's Edit tool in versions earlier than v2.1.307. It appeared when an edit tried to put that key into a valid settings file, and the change was refused. If you run such a version, open the file in a text editor and add the key there; Claude Code still loads the resulting file. When working in Claude Desktop, the relevant version is the one the Code tab uses, not the terminal's. The key, `sshHostCommands`, defines Desktop SSH connections that get their host from a command.